Higher cost, unwanted side effects, or an instruction that no longer changes anything can all appear when a setup tuned for an earlier Claude model runs unchanged on Claude Fable 5.2. Anthropic observed each of these outcomes when it tested instructions and interventions written for previous models. The remedy is a review of prompts and harnesses (the application code that manages the model's requests and tools) as part of migrating, reconsidering the practices that were designed around older model behavior.